Before clicking the button that checks a new storage connection, a developer at a library-catalog vendor wants to know whether the check might touch real files. For a customer-held Amazon S3 bucket with Claude Platform's Enterprise Frontier Safeguards (EFS), "Test setup" in the Claude Console and later checks have a dedicated role, `anthropic-efs-${RoleDigest}-verify`, assumed with source identity `anthropic-efs-verify`. Its object work is fenced in:

- Under `verify/` and `safeguards-data/verify/`, it may use `s3:PutObject`, `s3:GetObject`, `s3:GetObjectVersion`, `s3:DeleteObject` and `s3:DeleteObjectVersion`, and list versions.
- Under `inventory/` and `safeguards-data/inventory/`, the only files it can read are `manifest.json` and `manifest.checksum`.
- It reads the bucket's configuration.

The role has no object grant on `slab/` or `media/`, where retained data is written. A check writes, reads and deletes one small test object, and it also tries the roles, with some attempts meant to be refused.